"Which flag did we set to get this?" asks a developer on a language-practice app after a streamed reply stops early for the first time. She searches the request code for a moderation option and finds nothing that anyone enabled.

No flag is involved. What she saw is a streaming refusal, in which safety classifiers check a response while it streams and stop it for a possible policy violation. Streaming refusals are always on in the Messages API and always on in Managed Agents, which is in beta on the Claude API and Claude Platform on AWS.

Her work is on the receiving side. With the Messages API, she checks whether `stop_reason` is `"refusal"` once the stream ends and discards the partial text. With Managed Agents, she checks `stop_reason.type` and `stop_details.type` on the `session.status_idle` event.